**Troubleshooting: Terraform stops with an error on service account or federation resources**

*Symptom.* With the Anthropic Terraform provider (`anthropics/anthropic`, beta) on the Claude API, a plan, apply or destroy halts with an error when it reaches a resource such as `anthropic_service_account`, `anthropic_federation_issuer` or `anthropic_federation_rule`. The resources stay in Terraform state.

*Cause.* The provider block is using a login or a Workload Identity Federation profile that lacks the `org:admin` scope. Such a credential cannot see service account or federation resources. The error therefore says nothing about whether they still exist.

*What not to do.* Don't run `terraform state rm` to make the error disappear. Swapping in an Admin API key won't help either: among the main organization types, that key covers workspaces, workspace members and external keys, and nothing for service accounts or federation.

*Fix.* Give the provider block that manages these resources a credential with `org:admin`, then plan again. Any resource that really was deleted shows up in the plan as one to create.

- At a terminal, an organization admin obtains the credential with this login, which is refused to anyone else:

```sh
ant auth login --profile admin --scope org:admin --base-url https://api.anthropic.com
```

- In a pipeline, use a federation rule with the `org:admin` scope whose target is a service account with `organization_role` set to `admin`. Only the Claude Console can create a rule with that scope.

*If the error persists.* Look for an exported `ANTHROPIC_API_KEY` or `ANTHROPIC_AUTH_TOKEN`. Either one silently overrides all profiles unless the provider block sets `profile`, so the new credential may not be the one in use.